Claude Platform on AWS serves the beta List Eligibility Lists endpoint at `https://aws-external-anthropic.$AWS_REGION.api.aws/v1/user_profiles/eligibility_lists`. Requests are signed with SigV4 through curl's `--aws-sigv4` and `--user` options, and they carry `x-amz-security-token`, `anthropic-workspace-id`, `anthropic-version` and `anthropic-beta` headers. The endpoint returns the versions of the list that `policy` names, and only Anthropic-approved platforms can call it.

```bash
curl -G https://aws-external-anthropic.$AWS_REGION.api.aws/v1/user_profiles/eligibility_lists \
    -H 'anthropic-version: 2026-10-21' \
    -H 'anthropic-beta: platform-efs-attestation-2026-11-05' \
    --aws-sigv4 "aws:amz:$AWS_REGION:aws-external-anthropic" \
    --user "$AWS_ACCESS_KEY_ID:$AWS_SECRET_ACCESS_KEY" \
    -H "x-amz-security-token: $AWS_SESSION_TOKEN" \
    -H "anthropic-workspace-id: $ANTHROPIC_AWS_WORKSPACE_ID" \
    -d 'policy=policy'
```